# Troubleshooting: Claude Code ignores rules in CLAUDE.md

**Symptom.** A rule is written in CLAUDE.md, the guidance file that Claude Code loads at launch, but Claude keeps missing it.

**Likely cause.** The file has grown too long. CLAUDE.md is not enforced configuration. Its lines compete with one another for Claude's attention, and reliability on any one rule drops as lines are added.

**Fixes that tend not to work**

- *Adding "IMPORTANT" or "YOU MUST."* Emphasis seldom saves a rule that is being missed. A plainly worded line is enough for current models, and heavy emphasis mostly leads Claude to apply the rule more broadly than intended.
- *Moving text into imported files.* An import line such as `@.claude/conventions/testing.md` organizes a long file, but Claude expands the imported file inline at launch, in the place where it is referenced. All of the text still loads up front, so the context Claude reads is no smaller.

**Fixes that address the cause**

- *If the rule is getting lost,* make the file shorter. Claude follows more of a lean CLAUDE.md.
- *If the rule cannot bend,* turn it into a hook, code that runs before Claude acts and can block the action.

**Related symptom: Claude makes a mistake that no rule covers.** Fixing the output by hand leaves the file unchanged. Count the mistake as a bug report against CLAUDE.md. After explaining the correct behavior, say "add that to the CLAUDE.md file," and Claude writes the rule for you.